Intelligent expense auditing is a Claude-powered capability in Brex's platform, described in Anthropic's Brex case study as an AI-first workbench for finance professionals who review expenses. It proactively groups related expenses, flags policy concerns, and provides explanations with recommended actions. The study says this makes each review more meaningful and efficient.